The Excel Demo lives in the `excel-demo` directory of `anthropics/claude-agent-sdk-demos`, Anthropic's repository of sample applications for the Claude Agent SDK. It contains demonstrations of working with spreadsheets and Excel files using Claude. Setup and usage instructions are in the demo's own directory. Anthropic provides it for local development only, so it should not be deployed to production or used at scale.